`overage_status`, `overage_resets_at` and `overage_disabled_reason` are the three optional `RateLimitInfo` fields that describe pay-as-you-go overage usage in the Python Agent SDK. `overage_status` is a `RateLimitStatus` (`"allowed"`, `"allowed_warning"` or `"rejected"`), given if applicable. `overage_resets_at` is the Unix timestamp when the overage window resets. `overage_disabled_reason` explains why overage is unavailable, if status is `"rejected"`. `RateLimitInfo` arrives inside a `RateLimitEvent` message.

```python
# Excerpt of the RateLimitInfo dataclass
overage_status: RateLimitStatus | None = None
overage_resets_at: int | None = None
overage_disabled_reason: str | None = None
```